**Before I spend an afternoon on Anthropic's customer support agent guide for Claude Platform, what will the finished bot actually do?**

You end up with a customer support chatbot built on Claude that does three things. It answers customers' product questions, it keeps the conversation on topic, and it generates quotes through tool use, meaning Claude requests an external tool and works the result into its reply. The running example is car insurance: a customer asks about covering a new electric car, drifts off topic, gets steered back, and then asks for a quote. Anthropic's guide expects Python 3.10 or later and a Claude API key.